Roles are how surfaces get granted in Claude Enterprise. Once a surface (a place members use Claude) is switched on organization-wide, the admin attaches it to a group's role, and the group's Custom-role members receive it; members on built-in roles get every surface that is on. For any group getting Claude Code, the admin should involve the platform lead at the same time. The platform lead owns Claude Code managed settings, the boundary configuration, which should be ready when access is.